A junior lawyer has a finished draft that mentions a regulator's enforcement action against another company, and the head of legal is waiting for it. He asks whether he can forward it as is.

Not yet. The feature-risk-assessment skill in Anthropic's product-legal plugin (claude-for-legal repository) warns that any cases, statutes, regulations or enforcement actions it cites, especially in the Regulatory landscape and Precedent sections, were generated by an AI model and have not been verified against a primary source. Before the document reaches a decisionmaker, each citation should be checked in a legal research tool such as Westlaw, CourtListener or the firm's research platform. The check covers three things: accuracy, good law status and current enforcement posture. The skill gives its reason directly: "A risk assessment built on a fabricated enforcement action is worse than no assessment."